Permanent loss of a Slack channel's Claude Tag settings, sessions, memory, and other Claude Tag data is what a channel removal causes. How the channel was first set up makes no difference: one that existed in Claude Tag before Terraform managed it loses the same data. In Anthropic's Terraform provider, the action that triggers this irreversible removal is destroying the `anthropic_beta_claude_tag_slack_channel` resource. The provider makes the change through the beta Claude Tag API, which only Claude Enterprise organizations can use.